Because both members and administrators can add plugins directly in claude.ai, a Claude Enterprise organization may hold more plugins than its publishing pipelines have uploaded. A job that compares pipeline records with the organization's actual plugins might therefore find extra entries. Those entries show up in the inventory that the Plugins API provides, alongside the plugins that were published programmatically.